An inventory item in the Claude Security plugin's Early Reachability Audit is an audit priority, not a vulnerability. The inventory is a ranked list of sensitive or complex code paths reachable before authentication, without victim interaction or before a gating state transition. Listing a path there claims no exploitability, and the severity of individual bugs found along the way is not the point of this attack-surface-analysis stage.